**Scoring the conversation instead of the artifact**

Did the model ask for missing information before it generated anything? Did it produce student-facing materials proactively, without being prompted again? Were meaningful follow-up options offered at the close of Turn 1? These questions concern how a model behaves in conversation, separate from what the artifact contains. The K-12 rubrics that Anthropic and Learning Commons published in the k12-teacher-skills repository group them in the Model Scaffolding (M) bucket.